**Running the CrowdSec Security Engine from a terminal**

Bare-metal/systemd hosts, Docker and Kubernetes are the three environments in which a user can get Claude's help with the CrowdSec Security Engine. In each of them the work happens directly from the terminal, and it spans installing the engine, configuring it, managing it and debugging it. That capability comes from the CrowdSec skill, a plugin in the Claude marketplace.